Two setups commonly fail on the Claude Compliance API endpoints for organizations, roles, groups, effective settings and Security posture. In the first, someone created a Compliance Access Key and left `read:compliance_org_data` unselected. In the second, the client sends a Console Admin API key, which can't hold that scope. Both lead to the insufficient-scope error for organization data, a 403 that looks like this:

```text
Missing required scopes. Got: ['read:compliance_user_data'] Needed one of: ['read:compliance_org_data', 'read:org_audit']
```